# How to delete a memory store with curl on the Claude API

These steps remove a memory store through the Claude API's beta Delete a Memory Store endpoint, `DELETE /v1/memory_stores/{memory_store_id}`.

**1. Decide that the contents can go.** Deleting a memory store takes all of its memories and memory versions with it, and there is no undo.

**2. Set two shell variables.** Put the ID of the store in `MEMORY_STORE_ID` and your API key in `ANTHROPIC_API_KEY`. Read the ID again before moving on, because it determines which store is erased.

**3. Send the request.**

```bash
curl https://api.anthropic.com/v1/memory_stores/$MEMORY_STORE_ID \
    -X DELETE \
    -H 'anthropic-version: 2026-10-21' \
    -H 'anthropic-beta: agent-memory-2026-07-22' \
    -H "Authorization: Bearer $ANTHROPIC_API_KEY"
```

The command carries three headers. `anthropic-version` is set to `2026-10-21`, the beta header `anthropic-beta` is set to `agent-memory-2026-07-22`, and `Authorization` passes the API key as a bearer token. The `-X DELETE` option sets the HTTP method.

**4. Check the reply.** A successful call returns status 200 and a JSON body with this shape:

```json
{
  "id": "id",
  "memory_store_id": "memory_store_id",
  "type": "memory_store_deleted"
}
```

The strings `"id"` and `"memory_store_id"` on the right-hand side are placeholders; both fields hold the ID of the store that was deleted. Read `memory_store_id`, since `id` is deprecated.